Roofing crews get rescheduled whenever the forecast turns, so a developer at a contractor-dispatch startup wants Claude to be able to ask the Java backend for conditions at a job site. The Anthropic Java SDK lets a plain class serve as a tool, a function that Claude can request with parameters. The class's fields become those parameters, and two Jackson annotations from `com.fasterxml.jackson.annotation` supply the wording: `@JsonClassDescription` describes the tool itself, and `@JsonPropertyDescription` describes one parameter.

```java
import com.fasterxml.jackson.annotation.JsonClassDescription;
import com.fasterxml.jackson.annotation.JsonPropertyDescription;

enum Unit { CELSIUS, FAHRENHEIT }

@JsonClassDescription("Get the weather in a given location")
static class GetWeather {

    @JsonPropertyDescription("The city and state, e.g. San Francisco, CA")
    public String location;

    @JsonPropertyDescription("The unit of temperature")
    public Unit unit;
}
```

As `unit` shows, a field may have an enum type. Keep the class top-level or `static` nested, since Jackson Databind cannot instantiate non-static inner classes. It is registered through `addTool()` on the beta `MessageCreateParams` builder.